Professor Chen runs a materials science lab and wants every new graduate student to learn Claude basics during onboarding week. The schedule is tight, and she needs an actual number to put on the calendar next to safety training and equipment tours.

For general use of Claude, the fitting Claude Academy course is Claude 101, and its listed length is about 2.5 hours. It is made of 13 lessons and 1 quiz, the most lessons of the three "Start here" courses in the Claude for higher education collection. A three-hour morning would hold it with time to spare. In those 2.5 hours, her students learn to use Claude for everyday work, starting with a first conversation and effective prompting and continuing to projects, artifacts, skills, and connected tools.